Page 2 of the Impact Assessment Document in the Optimization Function Selection skill, part of Anthropic's bio-research plugin, is about communication and alignment. Its value system alignment entry records what drives the user, their definition of success, their approval sources (whose opinion matters and why), and how the project fits their values. Potential mismatches to avoid come next, each with a scenario in which it might happen and a way to prevent it through framing. A communication strategy follows, with parts for talks, papers, grants and mentors.